**The seventh contract, and the first from a chain skill**

The seventh handoff contract in Claude for Manufacturing, dated 2026-10-13, was the first to be emitted by a chain skill instead of an atomic one. The reason is that the design step producing it is part of Chain 1 itself: the design step of `rfq-to-quote` emits it, though an estimator can also supply it by hand. Its consumer is `quote-build`, which in the same chain also reads `intake-form.md` from `customer-inquiry-intake`. This seventh contract is `geometry-estimate.md`.